The data-visualization skill is part of the Data Analyst plugin, whose short name is `data`, in Anthropic's GitHub repository anthropics/knowledge-work-plugins. Its file is `data/skills/data-visualization/SKILL.md`. The skill covers four areas: guidance on choosing a chart, Python code patterns for visualization with matplotlib, seaborn and plotly, design principles, and accessibility considerations. Together these are aimed at creating effective data visualizations.